**Q: I'm writing our offboarding checklist. Does removing someone from the organization kill the Claude Enterprise MCP tunnel tokens they made?**

It doesn't. A tunnel token keeps working after the person who created it, or who deployed it, has left. Add these steps to the checklist:

1. Replace every connect token that the person handled. A connect token is what the tunnel client uses to connect out to Anthropic.
2. Have an Owner (a member with the Owner or Primary Owner role) revoke the setup token. A setup token is what adds a certificate authority (CA) to the tunnel.
3. After the revocation, check the tunnel's CAs.

Cover both groups of people: those who create tokens in claude.ai and those who deploy the tunnel stack.